**Our developers use Claude Code in the terminal with server-managed settings. How do those carry over when we leave Claude Enterprise for a cloud provider?**

They don't apply on a cloud provider, so policy for the Claude Code CLI has to arrive by file, macOS profile, or Windows registry. While setting up the new environment, deploy Claude Code managed settings that contain the provider variables, pinned models, model limits, and `allowedProviders`.

Developers have a task of their own: pulling down their cloud sessions before your cutoff date. Send them the developer checklist while you prepare users, so they finish in time.